Searching the web, executing code and asking Opus for guidance can all take place in the same agent loop on the Claude Platform, according to Anthropic. Access to Opus is declared as one more entry in the Messages API request, next to the tools that the agent already uses. The entry has the type `advisor_20260301` and belongs to the advisor tool, a beta feature announced on April 9, 2026.